PR Steward, the Claude Code feature that pushes fixes to GitHub pull requests, reports its estimated cost in two places. A single repository's estimated spend appears in the **Edit** dialog for that repository, which opens from the **Claude Ship** page in **Organization settings**. The estimated total for the whole Claude organization, covering the last 30 days, appears at claude.ai/analytics/pr-steward. Both figures are estimates.